# Worked example: a drug trial in the Synopsis and the SoA

Suppose a researcher runs the clinical-trial-protocol skill from Anthropic's anthropics/healthcare GitHub repository for a drug trial. The skill directs Claude through the following choices in the Protocol Summary.

**Phase and intervention.** Because the product is a drug, the Synopsis's Phase row reads "Phase 2" or "Phase 3". The intervention row gives name, dose, route and frequency, and the skill's own sample is "Pembrolizumab 200 mg IV Q3W". A description of the comparator or control is added. Had the product been a device, the Phase row would read "N/A" or "Pivotal Study", and the intervention row would give name, classification and a brief description of intended use.

**Population and sites.** Claude records target enrollment as N=X, the age range and whether participants are healthy volunteers or patients, then writes 1-2 sentences each on key inclusion and key exclusion criteria. The sites row covers single-site or multi-site, geographic location and an approximate site count.

**Schedule of Activities (SoA).** Rows fall into ten categories: Administrative (3-5 rows), Intervention (1-2), Concomitant Meds (1, continuous), Clinical Assessments (5-8), Laboratory (3-6), Imaging/Diagnostics (2-4), Efficacy (2-4), Safety (2-3), PROs or patient-reported outcomes (1-2, if applicable) and Special Procedures (0-3, such as biospecimen collection and PK sampling), lettered A to J.

Under Clinical Assessments, the physical exam is complete at baseline and final visits but directed at interim ones, height is recorded at screening only, and performance status uses ECOG/Karnofsky. Under Laboratory, women of childbearing potential (WOCBP) have a serum pregnancy test at screening and urine tests at visits. Disease assessment imaging is CT/MRI/PET per RECIST.